**Blank emails in a per-person usage report**

Noor groups sessions by email address for a quarterly adoption report. After several people left the company, their sessions collapsed into a single blank row.

She should group by `user.id` instead. On a Claude Compliance API local session, listed by `GET /v1/compliance/apps/sessions/local`, the `user` object is the authenticated user at the time of the session:

```json
"user": {
  "id": "user_01GpKpLmNoPqRsTuVwXyZaBc",
  "email_address": "engineer@example.com"
}
```

The `id`, prefixed `user_`, is always set, so attribution survives after an account is deleted or its owner leaves. The `email_address` is null when the account has been deleted or the user is no longer a member of an organization that the key may read. The messages endpoint cannot fill the gap, because it does not resolve email addresses and the field is always null there.